Pasted text that a user attached to a claude.ai message gets the same treatment as an uploaded PDF when a Claude Enterprise organization reads the chat through the Compliance API. Images, spreadsheets and documents belong to that group too, and every item appears in the form that claude.ai stored. Get chat messages (`GET /v1/compliance/apps/chats/{chat_id}/messages`) lists all of these user attachments in the message's `files` array.